**Q: I replayed my async-tool conversation into a new message thread after a 404. That fixes it for the rest of the conversation, right?**

It recovers that one request. With message threads, the Messages API beta that stores a conversation briefly on the server, replaying means sending your full copy in a new request with `"thread": {"type": "create"}`. The thread you get is as short-lived as the old one and expires 5 minutes after its last request. On some threads, every request that carries a later async tool result returns the 404 `thread_not_found` error again. Leave the replay path active for each late result instead of running it once. If most of your late results would outlive the thread, send the conversation without `thread`.